Fatima supports a Python service that several teams at a publishing house share. She digs through raw response headers by hand to find which workspace a call belonged to, and she has little insight into how her prompts are being cached.

The Anthropic Python SDK covers both. Version 0.123.0 (2026-08-18) added client helpers for accessing the workspace ID in response headers, which replace her manual parsing. Version 0.102.0 (2026-05-13) added support for the cache diagnostics beta, and cache diagnostics were reported as generally available in version 1.9.0 (2026-09-28). Earlier still, version 0.96.0 (2026-04-16) added token budgets and `user_profiles`.

An upgrade to 0.123.0 or later gives Fatima the header helpers and postdates the other two additions. Going on to 1.9.0 crosses 1.0.0, a breaking release that moved the client to httpx2.